`ANTHROPIC_API_KEY` and the environment key each authenticate one half of wrapping a Model Context Protocol (MCP) server as custom tools in Claude Managed Agents (beta). The Claude API key belongs to the first step, a script that lists the server's tools and declares them on the agent. Run that script wherever you create agents, not on the worker host. The environment key belongs to the second step, in which the self-hosted sandbox worker connects to the same MCP server and serves those tools.